An internal export job at a logistics company already pulls employees' Claude chats, files and projects every night through the Compliance API. The team now wants to add conversations from Claude Cowork and Claude Code, and the developer has opened tickets for a fresh credential and a settings change.

Those tickets can be closed. The Compliance API session endpoints, which list sessions and return their transcripts for Claude Enterprise organizations, require a Compliance Access Key with this scope:

```text
read:compliance_user_data
```

The chat, file, and project endpoints run on that very key and scope. Since the nightly job calls them today, it already holds what the session endpoints ask for. No new key, extra scope, setting or client update is needed; the developer only adds the session calls to the job.